An agent in the Claude Cookbook's Python recipe for async multi-agent orchestration sees peer messages as text at the end of a tool result. The text opens with "[Messages received while you were working:]" and holds one `<agent-message from="...">` block per message. It is built like this:

```python
body = "\n".join(
    f'<agent-message from="{m["from"]}">\n{m["content"]}\n</agent-message>' for m in msgs
)
return f"\n\n[Messages received while you were working:]\n{body}"
```

That formatting is the job of `Hub.render(msgs)` on the shared message hub. Its input comes from a call that clears the agent's inbox, installs a new `asyncio.Event` and hands back the structured messages, namely `Hub.drain(name)`.